**Planning meeting tomorrow. What does a Linked billing app not get to see that we need to design around?**

There are three gaps to cover. Linked billing, part of the Claude Platform OAuth beta, lets a customer's Claude organization pay for usage through your app, and the customer manages that link on Anthropic's pages. First, Anthropic doesn't tell your app when a customer unlinks it. Second, you can't see the spend cap that the customer set for your app or how much of it they have used. Third, Anthropic doesn't guarantee that its emails to the customer are sent or delivered. For each of the three, decide what your own product will tell the customer. Beta behavior can change.